Ravi already has Claude Code installed under his own login on a Debian VM and wonders whether the self-hosted Agent Proxy (public beta) for his team's runners can simply share that copy.

It needs its own. The proxy requires Claude Code v2.1.352 or later, installed with the native installer for the `agent-proxy` account alone, and that install is used only for the proxy. After confirming that `sudo -l` lists `use_pty`, Ravi runs this from his login; it works on Debian or Ubuntu:

```bash
sudo -u agent-proxy -H bash -c 'curl -fsSL https://claude.ai/install.sh | bash'
```

By default the installer takes the `latest` channel. Because the account's home folder is `/var/lib/agent-proxy`, later commands call the proxy's `claude` at `/var/lib/agent-proxy/.local/bin/claude` rather than the one Ravi installed for himself.